A DevOps engineer's in-house model gateway turns away every request from Claude's desktop app although the key is correct. The gateway looks for the key in an `x-api-key` header, and her logs show it arriving in the `Authorization` header.

In Claude Desktop on 3P, the third-party deployment, `inferenceGatewayAuthScheme` (since version 1.3036.0) sets how the gateway credential is sent on the wire. The default, `bearer`, uses an `Authorization: Bearer` header. The other value sends an x-api-key header, which is what her gateway expects:

```
inferenceGatewayAuthScheme: "x-api-key"
```

An older profile in her company may still carry the value `"sso"`. That value is deprecated, and its replacement is `inferenceCredentialKind: "interactive"`. The original value will keep working, and no end date has been set.